**Overlapping entries in a Claude Tag Bundle's repository lists**

A request that marks a repository read-only while also covering it with write access is refused, as in this JSON body:

```json
{
  "repositories": ["acme/*"],
  "read_only_repositories": ["acme/api"]
}
```

Putting the wildcard `acme/*` and the repository `acme/api` together in the write access list is refused as well. One rejected entry means that no part of the request is saved, including its valid entries. These rules apply to Update Bundle Repositories in the beta Claude Tag API, which is available only to Claude Enterprise organizations.